Jonas owns a shared project in the Code part of Claude Desktop for a game studio's build tools. One contractor has finished, another starts tomorrow, and meanwhile Jonas has spotted a typo in a message he lined up while Claude was still working.

Claude Desktop v1.22209.0 (2026-07-16) added Code controls for all three jobs. As the project owner, he can remove the departing contractor from the shared project and copy an invite link from the members dialog for the newcomer. These controls are for project owners.

For the typo, each queued message (one waiting to be sent) has its own row of actions: Edit in composer, Send now and Remove, with right-click support. Jonas right-clicks the message, chooses Edit in composer and corrects the word. Send now and Remove handle urgent or unwanted messages.